**Why one server has no listing block**

A Messages API request connects two remote Model Context Protocol servers through the beta MCP connector with `mcp-client-2026-09-15`, and the response shows an `mcp_tool_listing` block (the record of a server's tools) for just one. That is expected if the other server's tool list was pinned, which `mcp-client-2026-11-21` also allows. The API had no reason to ask that server: its toolset is made of precisely the entries supplied, adjusted by the set-wide `default_config` and the per-tool `configs`. The setting responsible is the `tools` array inside that server's `mcp_toolset`.